**Q: A teammate told me that acceptEdits in Claude Code means it never asks about anything. So it'll run whatever shell command it likes?**

Your teammate overstated it. In Claude Code's **acceptEdits** permission mode, two kinds of action go through without a prompt: file edits, and common filesystem Bash commands such as `mkdir`, `mv` and `cp`. Claude still checks with you before running other shell commands.

So Claude can edit a file, create a directory, or move and copy files without stopping, but a shell command outside that common filesystem group still gets a check first. Permission modes set how much Claude may do unasked, and you reach acceptEdits by pressing **Shift+Tab** to cycle through them.